**Q: In the Zoom plugin's WriteableBitmap example, the pixel bytes are 0, 0, 255. Reading that as red, green, blue, it paints the image blue, right?**

It paints the image red. The example method `CreateErrorBitmapSource`, in the UI Integration Guide for Zoom Video SDK Windows (the Zoom plugin in Anthropic's knowledge-work-plugins repository), creates its WPF `WriteableBitmap` with `PixelFormats.Bgr24`. Each pixel takes 3 bytes in blue, green, red order, so 255 lands in the red byte.

```csharp
for (int y = 0; y < height; y++) {
    for (int x = 0; x < width; x++) {
        byte* pixel = backBuffer + y * stride + x * 3;
        pixel[0] = 0;    // Blue
        pixel[1] = 0;    // Green
        pixel[2] = 255;  // Red
    }
}
```

Here `backBuffer` is the bitmap's `BackBuffer` cast to `byte*`, and `stride` is its `BackBufferStride`.